**What goes wrong when one Slack thread holds many tasks for Claude**

Stacking task after task into a single thread has a limit: the session behind the thread carries the whole conversation, and in time the thread outgrows what one session can hold. Separate threads avoid that and bring other gains. Each job can be reviewed by itself, Claude has full room to work, and configuration changes made after the older thread started are picked up. The Claude Tag habit is to start a new thread for every new task.